**Do I need separate credentials to connect Claude to Bronto? And does it matter where our data is hosted?**

No separate credentials are needed, because the Bronto connector authenticates with your existing Bronto login. That can be OAuth, SSO (single sign-on) or Google Social. Your admins control which of those login methods are permitted for MCP access, meaning access through the connector, so the method you normally use has to be one they allow. Location does matter when you set it up: you connect the endpoint for your data region, which is either EU or US.